Twenty conversation logs from a podcast show-notes agent on Claude Opus 5.5 sit in a folder, one `.jsonl` file per conversation and one request body per line. The developer's homemade comparison flags every moved cache marker and reordered key, burying whatever real change exists.

The Claude API skill's preserved-thinking migration workflow includes a script for this job. It takes the capture file of one conversation:

```text
python3 shared/preserved-thinking-migration/prefix_diff.py captures/conversation-0001.jsonl
```

`prefix_diff.py` compares each request with the next and reports `MATCH` or `MISMATCH`. It ignores the same differences that the Claude API ignores when it validates replayed `thinking` blocks, such as `cache_control` markers, key order and tool order. What remains are edits that can cost the model its earlier reasoning. The output quotes changed conversation content, so it is not safe to share.